**`--use-stored-auth` (MCP Inspector CLI)**

`--use-stored-auth` tells the Model Context Protocol (MCP) Inspector CLI to reuse a token that the web Inspector has already obtained on the same machine. When a refresh token is stored, the CLI refreshes the token before using it. The lookup is keyed by the server's URL, which is why the flag requires `--server-url` on the same command line. It is one of two flags, alongside `--stored-auth-only`, that make non-interactive runs of `mcp-inspector --cli` predictable.